Iteration is the lifecycle stage that follows acceptance of an extension in SEP-2133, the Final Model Context Protocol proposal created 2025-01-21. At this stage the Core Maintainers do not need to review changes. The extension repository maintainers review and accept them, and SHOULD coordinate through the relevant working group or groups. Because extensions are independent of the core protocol, they may be updated and deployed at any time, but every change MUST account for backwards compatibility in its design.